An animal shelter's intake form takes free-text notes from volunteers and needs records with species, age, and temperament fields. The developer uses Claude Haiku 4.5 and keeps a cleanup function for responses that come back in the wrong shape.

Structured outputs, which guarantee that Claude's responses conform to a schema, can replace that function. The feature added Claude Haiku 4.5 support on December 4, 2025. On January 29, 2026 it left beta on the Claude API for Claude Haiku 4.5, Claude Sonnet 4.5, and Claude Opus 4.5. That release expanded schema support, improved grammar compilation latency, and removed the need for a beta header. The format is set in `output_config.format`.

Platform matters if the shelter hosts elsewhere: on January 29, 2026, structured outputs remained in beta on Amazon Bedrock and Microsoft Foundry.